**Quick one: when a Claude Messages API response runs out of output room in the middle of calling my tool, can I salvage it?**

Send the request again with a larger limit. Every Messages API request sets `max_tokens`, and when Claude reaches that limit the response is cut off and its `stop_reason` is `max_tokens`. If this happens during tool use, the fix is to retry the same request with a higher `max_tokens` value so that Claude has room to finish. For example, a request that stopped at `max_tokens=1024` can be resent with a bigger number. A response that is ready for you to run a client tool has a `stop_reason` of `tool_use`, so check the stop reason before executing anything.